**`RequireAuthorization` on a C# MCP endpoint**

`RequireAuthorization()` with no argument lets any valid token through to a Model Context Protocol (MCP) endpoint built with the C# SDK. It doesn't check scopes, the permissions listed in a token's `scope` claim. Passing a policy name changes that. Define the policy, then apply it after the authentication and authorization middleware; `mcpPath` is the endpoint's path, such as `/mcp`.

```csharp
builder.Services.AddAuthorizationBuilder()
    .AddPolicy("mcp:tools", policy => policy
        .RequireAuthenticatedUser()
        .RequireAssertion(context => context.User.FindAll("scope")
            .SelectMany(claim => claim.Value.Split(' '))
            .Contains("mcp:tools")));

var app = builder.Build();

app.UseAuthentication();
app.UseAuthorization();

app.MapMcp(mcpPath).RequireAuthorization("mcp:tools");
```